**Do cached tokens need adding to the input count on spans?**

*My understanding is that total input equals input tokens plus cache reads plus cache writes. Should my OpenTelemetry query for Claude spans use that formula?*

No. On the OpenTelemetry spans from the Claude API and the Anthropic SDK, `gen_ai.usage.input_tokens` already includes the tokens read from the prompt cache and the tokens written to it. Adding the cache attributes on top counts those tokens a second time.

For a total, sum `gen_ai.usage.input_tokens` and `gen_ai.usage.output_tokens` alone. Do so only on the spans meant for counting: `anthropic.model_request`, `anthropic.compaction`, and `anthropic.session.outcome_evaluation`, plus `anthropic.messages.create` spans of kind `CLIENT` for requests without API spans. Those client spans also need their compaction token attributes added when the API compacts the context.